A veterinary clinic's visit-notes service runs in a Kubernetes pod with a helper container that keeps a fresh identity token in a shared folder. The developer told the application only the folder's name and is unsure what the full setting should be.

For Workload Identity Federation (WIF) with the Claude API, the workload finds its token through the `ANTHROPIC_IDENTITY_TOKEN_FILE` environment variable, set on the application container. The token is a JWT-SVID, the signed JSON Web Token that SPIRE issues as a workload's identity. The spiffe-helper sidecar writes it under `cert_dir`, so the path joins two `helper.conf` values:

```text
cert_dir = "/var/run/secrets/anthropic.com"

jwt_svids = [{
    jwt_audience       = "https://api.anthropic.com"
    jwt_svid_file_name = "token"
}]
```

The directory plus the file name gives the value for the application container:

```text
ANTHROPIC_IDENTITY_TOKEN_FILE=/var/run/secrets/anthropic.com/token
```